**No password to remember**

Having completed setup for a comic shop's recommendation bot, a developer goes looking for a login form for Anthropic's dashboard and tries to recall which password he chose.

With Claude Models on Google Cloud (Anthropic managed), an email address can't be used to sign in to the Anthropic organization. Entry is through the Claude page in the Google Cloud console. Once the organization is active, the button there becomes **Open Claude Console**. Clicking it makes Google Cloud check his IAM access, then redirects the browser to `platform.claude.com`, where he is already signed in to the new organization. Of the predefined roles, only `roles/claude.admin` on the project permits this.

Google may interrupt by asking to allow the Claude Console, or by showing "Access blocked". In that case a Google Workspace or Cloud Identity administrator has to allow the Claude Console in Google Workspace.